**Q: New to this plugin. After the propose-detectors workflow finishes, where do its results end up? Will I even see them?**

You should see them. In the fraud-detection skill of Anthropic's anthropics/healthcare repository, `PROPOSE-DETECTORS.md` gives Claude two instructions for whatever the propose-detectors workflow returns. Claude is to write it to a markdown file and to surface it to the user. The file goes here:

```
$FRAUD_OUT_DIR/proposed-detectors.md
```

That puts it in the same directory as `referrals.final.json` from the sweep. The file covers both kinds of proposal the step produces: deterministic detectors, which are SQL-based script stubs, and adjudicate-time checks, which are markdown notes for patterns that need judgment.